A reset, a compaction or a fresh session can interrupt an agent in the middle of its work. The Dazzer plugin for Claude, which connects an AI to a memory shared by a user and their team's AI tools, treats holding on to the agent's working place through those events as part of what the person installed Dazzer for. How that place survives is described in the plugin's keeping-your-place skill.